How many garage networks can be cleared to call Claude, and how broad can each entry be? A parking operator asks this while designing a tool that registers sites for its driver-support assistant. One inherited entry is a `/7`.

The IP allowlist Admin API, in beta under the header `anthropic-beta: admin-ip-allowlist-2026-10-22`, reads and replaces the list of address ranges that an organization admits. Three size limits shape the design:

- The list holds at most 1,000 ranges.
- One request can make at most 450 changes, counting ranges added plus ranges removed.
- A range being added can be no broader than `/8` for IPv4 or `/32` for IPv6.

A range or list that is already over these limits can stay, so the old `/7` survives. The tool must include it in every write, because a write replaces the whole list and a removed over-limit range can't be added back.